**Worked Example: A Landing Page That Does Not Convert**

Suppose a B2B (business-to-business) marketer runs `/performance-report`, a command of Anthropic's Marketing plugin, and pastes a large export of campaign metrics. The conversion rate is below target, while bounce rate and time on page look healthy. Here is how the guidance in the plugin's performance-report skill applies.

*Locating the stage.* The skill links a high bounce rate or low time on page to the Consideration stage, where the levers are landing page content, page speed, content relevance and UX (user experience). Those signals are absent in this case. A low conversion rate points instead to the Conversion stage, whose levers are the offer, the CTA (call to action), form length, trust signals and page layout.

*Planning the test.* The marketer picks form length. Because the skill advises testing one variable at a time, the offer and CTA stay unchanged. Conversion rate is fixed as the success metric before launch, and the required sample size is calculated up front so that the test is not ended early. The test runs for a minimum of one full business cycle, typically one week for B2B.

*Shaping the report.* The skill directs Claude to use tables for the data, put key numbers and trends in bold, and keep the executive summary short enough to forward to leadership. Since this user supplied many metrics, the condition for adding a "detailed appendix" of granular data is met.

*Closing.* Claude is then instructed to offer four follow-ups: a slide-ready summary, a stakeholder email with key takeaways, a deeper look at any metric or channel, or a reporting template to reuse next period.